A wildfire planner at a state forestry office is back for another season, and her account was switched off last autumn. Jun, an Owner of the office's Claude for government organization, looks for her on the **Users** page of the organization admin portal and doesn't see her name.

Deactivated accounts appear once Jun turns on **Show deactivated** under **Filters**. He then opens the **…** menu on her card and selects **Reactivate**.

The reactivated account keeps its role but not its seat tier, which is the setting that controls the Claude models a person can use and how much. Jun follows up by choosing a tier from the **Seat tier** dropdown on her card, because a user without one has no model access. If her menu had said **Managed by your identity provider**, the reactivation would take place in the directory instead.